The connect sequence of the Claude Managed Agents (beta) TypeScript reference custom tool loop opens the event stream first, stops if the session is `"terminated"`, resets its state, replays history through the `track` handler, calls `updateTasks()` once and then reads the stream. Opening the stream before listing history leaves no gap for an event to fall into.

```typescript
const sessions = client.withOptions({ maxRetries: 10 }).beta.sessions;

stream = await sessions.events.stream(session.id);
if ((await sessions.retrieve(session.id)).status === "terminated") break;
seen.clear();
calls.clear();
states.clear();
done = false;
for await (const event of sessions.events.list(session.id)) track(event);
updateTasks();
```

These lines sit inside the loop's `while (true)`.